A compliance officer starts each day with a summary of legal items from her email, calendar and chat. She always reads the week's deadlines and always skips the newsletter items, and she wonders whether the summary is meant to stay the same every morning or adjust to her.

She uses `/brief daily`, the morning mode of the `/brief` skill in Anthropic's legal plugin. The skill's general notes tell Claude, for daily briefs, to learn the user's preferences over time, namely what they find useful and what they want filtered out. In her case the deadlines are the useful part, and the regulatory or legal update newsletters are what she would want filtered. The note names daily briefs specifically; the skill's other two modes are the topic brief and the incident brief.